Cryptic crossword clues need step-by-step work, so the maker of a puzzle-checking site on Claude Opus 4.5 borrows a setting from a newer project that lets the model choose how long to reason. The Claude Messages API answers with a 400 error.

The borrowed setting was `thinking` type `"adaptive"`, which Claude Opus 4.5 and Claude Haiku 4.5 do not support. These two models have thinking off when the field is missing, and they accept `"disabled"`, which also means no thinking. Their only way to think is type `"enabled"`: extended thinking, where Claude works against a token budget given in the required `budget_tokens` field.

```json
"thinking": {"type": "enabled", "budget_tokens": 10000}
```

Extended thinking is deprecated, and `"adaptive"` is the type to use on models that accept both. Opus 4.5 and Haiku 4.5 accept only `"enabled"` of the two.